**Decision guide: should a law school clinic use the supervisor review queue?**

The Claude for Law School Clinics plugin (`legal-clinic`), published in Anthropic's claude-for-legal GitHub repository, includes a skill called supervisor-review-queue. It is a review queue for the supervising professor: work produced by law students waits there for the professor's approval before it goes to a client or a court.

**It is a choice.** The queue is optional. The plugin's cold-start interview, run at setup, asks the professor which of three supervision models the clinic wants, and the formal queue is one of them. The skill is active only when the supervision style in `~/.claude/plugins/config/claude-for-legal/legal-clinic/CLAUDE.md` is "formal review queue". Under any other style it stays dormant. The professor makes the decision at setup and can change it later.

**What to weigh.** The skill itself calls a formal review workflow "genuinely an open question for clinic adoption" and names three things on which the answer depends:

- the experience level of the students
- the caseload
- how the professor already runs supervision

Some clinics want a formal gate, in which a student drafts, the professor reviews and the output is released. Other clinics find that too prescriptive and supervise through case rounds and one-on-ones.

**What choosing it does not change.** A professor who turns the queue on still does the approving, because the skill does not auto-approve. Nor does the queue replace the supervision structure that the clinic already has. It gates work product, and it is not a substitute for case rounds, one-on-ones or watching students in action.